**Why a second request knows nothing about the first**

A developer might expect Claude to remember the previous question when a new one arrives, the way a chat partner would. With the Amazon Bedrock API that memory does not exist, because calls are fully independent of one another. Sent messages and received responses both go unstored by Bedrock and by Claude. Any conversation history has to live in the calling application and travel along with each new request.